`ListResourceTemplatesResultResponse` is the successful response a Model Context Protocol (MCP) server sends for a `resources/templates/list` request in the 2026-07-28 schema. It is the JSON-RPC envelope, made of `jsonrpc: "2.0"`, an `id`, and a `result`. The `result` has the type `ListResourceTemplatesResult`, which holds the server's resource templates.

```typescript
interface ListResourceTemplatesResultResponse {
  jsonrpc: "2.0";
  id: RequestId;
  result: ListResourceTemplatesResult;
}
```